**Q: I'm listing message batches from PHP. Do I have to write my own loop that asks for page 2, page 3 and so on?**

No. List methods in the Claude API do return results in pages, but the Anthropic PHP SDK attaches an auto-paginating iterator to every list response. That iterator requests the following pages for you as you loop, so there's no manual page-fetching code to write:

```php
$client = new Client();

$page = $client->beta->messages->batches->list(limit: 20);

foreach ($page->pagingEachItem() as $item) {
    echo $item->id, PHP_EOL;
}
```

The example uses the beta Message Batches list method, and the same convenience comes with each list response that the PHP library returns.